`SessionStart` hooks in Claude Code match on how the session started: `startup`, `resume`, `clear`, `compact`, or `fork`. `SessionEnd` matches on why it ended: `clear`, `resume`, `logout`, `prompt_input_exit`, or `other`. `Setup` matches the CLI flag that triggered setup, `init` or `maintenance`. `PreCompact` and `PostCompact` match the compaction trigger, `manual` or `auto`, and `Interrupt` matches the interrupt source: `user`, `session`, or `system`.

```json
{
  "hooks": {
    "SessionStart": [
      {
        "matcher": "startup|resume",
        "hooks": [
          { "type": "command", "command": "/path/to/on-start.sh" }
        ]
      }
    ]
  }
}
```